Tomás freelances as a data engineer. His laptop is signed in to Claude Code with his personal Claude subscription, but for a new project he wants to pay by API usage instead.

The Claude Code CLI handles this with two commands. `claude auth logout` logs out of his Anthropic account, and `claude auth login` signs in to one. Adding `--console` signs in with Anthropic Console for API usage billing instead of a Claude subscription:

```bash
claude auth logout
claude auth login --console
```

The login command has two other flags. `--email` pre-fills the email address, and `--sso` forces SSO (single sign-on) authentication. One exception applies: if managed settings require a Claude apps gateway sign-in, `claude auth login` must be run with no flags in a terminal, on Claude Code v2.1.316 or later.